**Where the access token goes for an agent's external tools**

A flower wholesaler's order system has a tool server that needs an access token, and the developer wiring Claude to it keeps looking for a field in the agent definition to paste the token into. In Claude Managed Agents (beta), the credential belongs elsewhere, because MCP server setup is split across two objects. The agent, the reusable definition, declares the server in `mcp_servers` with no auth. The session, one run of that agent, attaches vaults, which hold credentials for those MCP server URLs, through `vault_ids`.

With the TypeScript SDK, where `client` is `new Anthropic()` and `environment` and `vault` already exist:

```typescript
const agent = await client.beta.agents.create({
  name: "Order Agent",
  model: "claude-opus-5-6",
  mcp_servers: [
    { type: "url", name: "orders", url: "https://orders.example.com/sse" },
  ],
  tools: [{ type: "mcp_toolset", mcp_server_name: "orders" }],
});

const session = await client.beta.sessions.create({
  agent: agent.id,
  environment_id: environment.id,
  async_tools: { type: "enabled" },
  vault_ids: [vault.id],
});
```

Create the agent once during setup, store its ID and reuse it for each session.